**The `org:admin` token and its two environment variables**

An `org:admin` access token is the credential for Claude Admin API requests that set up customer-owned storage in Enterprise Frontier Safeguards (EFS, beta). The account that owns the token needs the admin role. Anthropic SDKs read the token from `ANTHROPIC_AUTH_TOKEN`. Unset `ANTHROPIC_API_KEY` as well, because an SDK that finds both variables sends the API key.

```bash
export ANTHROPIC_AUTH_TOKEN="<org:admin access token>"
unset ANTHROPIC_API_KEY
```